The math-proof skills in Anthropic's Claude Code plugin take options placed before the problem. `DIR=path` picks another run folder, and `siege` accepts settings such as `MAX_ROUNDS=8`, which its SKILL.md lists:

```
/math-proof:siege DIR=path MAX_ROUNDS=8 problem.md
```

A sub-agent's thinking effort is changed differently. The user copies its file from the plugin's `agents/` folder into `~/.claude/agents/`, leaves the `name:` line unchanged and edits the `effort:` line. That copy takes precedence over the plugin's.